Offering **Auto** mode for tasks in the Claude tab does not make it the starting mode. In Claude Desktop on third-party (3P), where inference goes through a provider the organization configures, new tasks begin in whichever mode the user chose last on that device, falling back to **Manual** when no choice was made. Scheduled tasks use a separate permission mode of their own. Auto mode requires a model that supports it, and it is offered once an administrator sets `autoModeEnabled` to `true`.